**Claude on Google Cloud's Vertex AI: compliance authorizations**

Claude on Google Cloud's Vertex AI was authorized for FedRAMP High and IL2 workloads, Anthropic announced in an article dated April 2, 2025. In Anthropic's account, the authorizations enabled federal agencies and defense organizations to use its models while meeting strict compliance requirements. The announcement concerned Claude as offered through Vertex AI.